**Batches on the Claude API are guaranteed to finish in 24 hours, so I can promise customers a delivery time based on that. Correct?**

That reads the window as a service commitment, which it isn't. Batch results arrive asynchronously within 24 hours, and the 24 hours is an expiry, not an SLA (service-level agreement). Don't build a customer promise on top of it.

Keep user-facing work on synchronous requests. Reserve batch processing, with its 50% discount on every token, for work nobody is waiting on, such as evaluation runs, backfills and scheduled jobs.